Launching new wireless experiences and tackling complex engineering challenges in minutes were the two examples of Claude use given in a Dec 17, 2026 article among Anthropic's enterprise announcements. The aim the article described was to improve how the company builds technology and how it delivers better customer experiences. The company it profiled was T-Mobile.